**Q: I'm jumping into the prompt evaluation part of Claude Academy's "Building with the Claude API" course. What is the example prompt supposed to do, and what counts as a good answer from it?**

The prompt being evaluated helps users write code for AWS use cases. It covers three types of output:

- Python code
- JSON configuration files
- Regular expressions

The key requirement concerns the shape of the reply. When a user asks for help with a task, the output should be clean and in one of those three formats, with no extra explanations, headers or footers. If a user asks for a regular expression, for example, the goal is the regular expression alone. A reply that wraps it in an introduction and a closing explanation misses the requirement.